While a stopped background session's process starts up, Claude Code v2.1.208 began filling the wait with the final screenful of that session's transcript, so the user could reread where the conversation left off. Previously the only thing on screen was the note `Session is starting`. The change concerned attaching to a session, which is how you enter the full conversation of a row in the research-preview agent view.